The scheduling helper for a music school has one top-level `cache_control` field on its Claude Messages API requests. Its developer copies that setup into a startup call meant to preload the lesson policies, and parents' first messages get nothing from it.

The top-level field turns on automatic caching, which puts the cache breakpoint on the last block. In a pre-warm request (`max_tokens: 0`, no output generated) the last block is the placeholder user message, which real requests do not contain.

Pre-warming calls for an explicit breakpoint on the last block shared with the follow-up request, typically the system prompt or tool definitions. In the Python SDK:

```python
client.messages.create(
    model="claude-opus-5-6",
    max_tokens=0,
    system=[
        {
            "type": "text",
            "text": "Lesson policies and teacher schedules...",
            "cache_control": {"type": "ephemeral"},
        }
    ],
    messages=[{"role": "user", "content": "warmup"}],
)
```

The entry now ends at the system prompt, so parents' requests that send the same system block can read it.